Workload authorization grants that Anthropic signs are a feature of the hosted Claude Managed Agents service and aren't available on a self-hosted Claude Managed Agents server. A self-hosted server is its own token issuer. In place of the Anthropic-signed grant, have your server sign a token for each agent.